Anglers ask a fishing-report agent about tides, and every web lookup comes back empty. The developer had created a tightly restricted cloud setup without naming a single host, assuming the built-in browsing was a separate matter.

In a Claude Managed Agents (beta) environment with `limited` networking, `allowed_hosts` governs the web tools as well. With no entries, neither `web_search` nor `web_fetch` returns a result or a page. A tool with no list of its own draws only from the hosts listed there. This Python call admits the tide site:

```python
environment = client.beta.environments.create(
    name="fishing-report",
    config={
        "type": "cloud",
        "networking": {
            "type": "limited",
            "allowed_hosts": ["tides.example.com"],
        },
    },
)
```

The addition has a side effect: `tides.example.com` is now open to code in the sandbox too. The developer should also set `allowed_domains` on each web tool.